**Compaction: what it offers and what it does not**

Compaction is the Claude API's general-purpose way to keep an agent's context window lean. It summarizes dialogue and tool results together, so important content survives in condensed form. With it, an agent can continue in conditions where it would otherwise be cut off at the context limit or swamped by accumulated tokens. Two things lie outside its scope. Compaction does not give verbatim fidelity on specifics, and it does not provide cross-session persistence, meaning that nothing is carried over to a later session by compaction alone.